**Trying another model for one Claude Code session**

To change models in Claude Code without changing what future sessions start with, open the model picker by running `/model` alone, then press `s` on the row you want. An ordinary interactive switch with `/model`, including one that names the model as an argument, stores that model as the default for new sessions. Effort level can be changed with the left and right arrow keys, provided the model supports it.